What happens to a session that already has async tools if new sessions can no longer get them? In Claude Managed Agents, which is in beta, it keeps its async tools. Anthropic ending the offer for new sessions affects creation requests, which fail with status 400 and the text `is not available for this session`. For those new sessions, omit the `async_tools` field or contact support.